# Conference Room Connector scopes in Zoom's classic OAuth model

Conference Room Connector, abbreviated CRC, is one of the product groups in the list of classic Zoom OAuth scopes that ships with the Zoom plugin for Claude (the file `classic-scopes.md` in its oauth skill, in anthropics/knowledge-work-plugins). Each scope is a permission tied to a list of associated APIs. Three scopes in this group deal with API Connectors, and another deals with a sub account's CRC configuration.

For viewing, there is `apiconnector:read:admin`. It lets an app see all API Connector information through three calls: List API Connectors, Get an API Connector and Get an API Connector's private key. Changes belong to `apiconnector:write:admin`, which lists four calls: creating a connector, updating it, deleting it and updating its private key. The private key is therefore handled in both scopes, with retrieval in the read scope and replacement in the write scope.

The scope `apiconnector:master` is aimed at a different target. It allows an app to view and manage the API Connector information of a sub account, and its seven associated APIs join the two admin lists together: list, get, create, update and delete connectors, and get or update a connector's private key.

A second sub account scope, `crc:master`, is described as "View and manage sub account's CRC configuration". Its description mentions management, yet its list holds one API, Get participant identifier code.